**Plans, platforms and compliance settings that decide access**

Three settings make the feature unavailable to a Claude organization: Zero Data Retention, the HIPAA configuration, and customer-managed encryption keys (CMEK). Two more, FERPA and Access Transparency settings, prevent an organization from starting it. The organization also has to be on a Team or Enterprise plan, and the supported platform is github.com, with GitHub Enterprise Cloud included. These are the availability limits of Claude Approvals, the pull request approval check that Claude Ship offers in public beta.